# Decision guide: when to use Remove Workspace From Service Account

The Claude API's beta organization API lets an organization take a service account out of a workspace. Four questions show whether Remove Workspace From Service Account suits the job.

**Is the goal to end one service account's membership in one workspace?** That is what the endpoint does. Each call names a single pair:

```
DELETE /v1/organizations/service_accounts/{service_account_id}/workspaces/{workspace_id}
```

**Which side does the code start from?** The route above is addressed from the service-account side. It mirrors `DELETE /workspaces/{workspace_id}/service_accounts/{service_account_id}`, which is addressed from the workspace side. A tool that handles one service account and steps through several workspaces reads naturally with the service-account route. For a tool organized around one workspace, the workspace-side route matches its structure better.

**Are both IDs at hand?** The path takes two string parameters: `service_account_id` identifies the service account, and `workspace_id` identifies the workspace. Choosing between the mirrored routes doesn't reduce what has to be known, since both paths contain both IDs.

**What state is the workspace in?**

| Target | Result of the DELETE |
|---|---|
| Archived workspace | HTTP 400 |
| Membership already removed | HTTP 200 |
| Default workspace, implicit membership | HTTP 200, no-op, membership persists |
| Default workspace, explicit row | Reverts to the implicit `workspace_user` membership |

A batch job should skip archived workspaces or expect a 400 for each of them. The caller also needs an OAuth access token with the `org:admin` scope, because an Admin API key is not accepted.